# Self-test: reading results in an eval hill-climb

Each question describes a moment in eval hill-climbing, where a Claude-powered app is changed round by round and scored on a fixed eval with train and test splits. A *rep* is one repeated run of a case, and a *variant* is the app as it stood in one round.

**1. With few reps per case, a variant loses ground on train and gains on test. Is the change a keeper?**

Not yet. At low rep counts this combination is read as noise. The change survives only if a second run shows the same pattern.

**2. The interval on variant `v4` is too wide to compare with baseline. Is a new round directory required?**

No. The report recomputes from whatever rows `results.jsonl` holds, so appending further reps to that file and rebuilding narrows the interval. Baseline's `results.jsonl` should receive extra reps too, or the comparison is unfair.

**3. A citation-accuracy metric is introduced at round six. What must happen to rounds one through five before anyone recommends a winner?**

They are re-graded in place. Old and new variants can be compared apples-to-apples only when all of them carry the new metric.

**4. The grader is a model-as-judge, and a one-sentence prompt edit produces an implausibly large gain. What is checked, and what is written down?**

A handful of outputs are read by hand to confirm that the judge isn't rewarding a surface pattern that the edit happened to introduce. The concern goes into that round's `summary.json` as a one-line `suspicious` string, which keeps it attached to the variant. The full report viewer displays it as a warning badge.